Speaking a message to Claude from an Android home screen takes one tap, which opens a fresh chat and gets voice dictation going. Voice permissions may have to be granted if that has not been done before. The control for this is the microphone button of the Claude Android widget, which runs on Android 8.0 Oreo or newer. Chats begun this way are counted against the person's usage limit.